One environment script can be shared by several local MCP servers in Claude Desktop on 3P, because the script is normally told which `managedMcpServers` entry it is running for. An `envHelper` script on a `stdio` entry reads that entry's `name` from `CLAUDE_CODE_MCP_SERVER_NAME`. Three habits apply to handling it: double-quote the variable, check it against a known set of names, and keep it out of any other command.

```sh
#!/bin/sh
if [ "$CLAUDE_CODE_MCP_SERVER_NAME" = "tickets" ]; then
  echo '{"REGION":"eu"}'
else
  exit 1
fi
```